# How to handle large data in a Claude Code mod

Mods are Claude Code plugins whose hooks reach files, processes, and the network through the mods API (`$`). Most of those channels stop at 4 MiB, but they react differently to more.

1. **Read big files in parts.** `$.fs.read` and `$.fs.write` handle 4 MiB for one file. From v2.1.326, pass `offset` and `length`, both in bytes, to read a larger file piece by piece:

```js
const first = await $.fs.read(path, { offset: 0, length: 1048576 });
const second = await $.fs.read(path, { offset: 1048576, length: 1048576 });
```

2. **Check command output for cuts.** `$.process.run` keeps 4 MiB of `stdout` and 4 MiB of `stderr`. If a stream was cut, `isStdoutTruncated` or `isStderrTruncated` is `true`. The timeout is 30 seconds by default and 10 minutes at most.

3. **Measure uploads first.** `$.http.fetch` rejects a request body above 4 MiB, counted in characters. One call has 30 seconds, redirects and body included, and follows up to 5 redirects.

4. **Expect two outcomes for large downloads.** A response's `text` contains the first 4 MiB and the rest goes unread. If `Content-Length` declares more, the call rejects instead, with a reason ending `is over the 4194304-byte limit`. That header is ignored for 204, 205, and 304 responses (v2.1.299 or later) and for a final `HEAD` request after any redirects (v2.1.296 or later).

5. **Watch stored and session data.** `$.store` holds 4 MiB of JSON in total. `$.session.messages()` gives the newest 4,096 entries, and `$.session.redact` rejects text over 100,000 characters.